**Sentry team and member endpoints**

`/api/0/organizations/{org}/teams/` lists teams on GET and creates one on POST with a body of `name` and `slug`. A single team lives at `/api/0/teams/{org}/{team}/`, which has `members/` and `projects/` sub-paths. For people across the organization, `members/` lists org members with their roles and `users/` lists members with linked team information. These paths come from the sentry-api skill in Anthropic's claude-tag-plugins repository.

```
GET/POST       /api/0/organizations/{org}/teams/
GET/PUT/DELETE /api/0/teams/{org}/{team}/
GET            /api/0/organizations/{org}/members/
GET            /api/0/organizations/{org}/users/
```